Having decided that she wants to lead Claude events in her city with Anthropic's support, a product photographer named Ingrid asks what steps stand between her and a first gathering.

The path into the Claude Community Ambassadors program, Anthropic's program for local Claude community leaders, has three stages. First, Ingrid completes the application, telling Anthropic about her background, her experience and why she wants to build her local Claude Community. Second comes review: Anthropic says it reviews every application, and qualified candidates are invited to interview in a short screening call, so the call is not automatic for all applicants. Third, once accepted, she signs the Ambassador Agreement, joins the private Slack shared with fellow Ambassadors and the Anthropic team, and starts planning her first event.